**One contract, two audiences**

*Our attorneys want detail and terms of art. Our sales staff want three plain lines. Can Claude Opus 5.6 do both, or do I need separate models?*

One model can cover both, because Claude Opus 5.6 adapts its summarization style to the prompt. By changing the prompt's details, you can make a summary more or less verbose, have it use more or less technical terminology, and move it to a higher or lower level.

Write two prompts for the same document. The attorneys' version might say, "Give a detailed, clause-level summary using precise legal terminology." The sales version might say, "Give a short, high-level summary in everyday language." Send each to `claude-opus-5-6` along with the contract text.